The prompt caching multipliers on the Claude API, which set cache write and cache read prices relative to base input, stack with other pricing modifiers. Examples of such modifiers are the Batch API discount, long context pricing and data residency. For a model whose price depends on prompt length, tokens read from the cache and tokens written to the cache both count toward the length of the request's prompt.